`permission_policy` appears under `default_config` on the tool entry for `agent_toolset_20260401`, the pre-built toolset of Claude Managed Agents (beta). When an agent is created without a configured policy, the response shows the default that takes effect, `always_allow`:

```json
{
  "type": "agent_toolset_20260401",
  "default_config": {
    "permission_policy": { "type": "always_allow" }
  }
}
```

That value applies unless you configure a policy yourself.